Automatic model switching, which re-runs a flagged Claude Sonnet 5.6 or Sonnet 5.5 request on another model, behaves identically across Claude on the web, Claude Mobile, Claude Desktop, Claude Cowork, Claude Code, Claude Design, Claude for Microsoft 365, Claude Tag and Claude Science. The Claude API is the exception. Model switching works differently there, since it isn't active by default and customers have to opt into fallbacks and configure them.